Anyone who submits a contribution should expect to be asked to confirm its licensing. For the licensing of the project itself, the place to look is the file named LICENSE. Both points close the CONTRIBUTING.md document that accompanies the Amazon Bedrock edition of Anthropic's Prompt Engineering Interactive Tutorial in the anthropics/courses repository on GitHub.